For evaluating content against Google's Search Quality Rater Guidelines, the Claude plugin marketplace offers a plugin from Devkind. The marketplace page credits Devkind as the maker and marks the entry "Anthropic verified". Three names therefore appear with different roles: the guidelines are Google's, the plugin is Devkind's, and the verification mark bears Anthropic's name. That plugin is called Search Quality Rater.